Brewers using a fermentation-log assistant can pair their tank-sensor service at any point in a chat. The service exposes its tools as an MCP server, and the developer wants the whole set to appear mid-conversation without rewriting `tools`.

Two betas combine for this. `inline-tools-2026-09-15` lets an appended `role: "system"` message carry a `tool_addition` block whose `tool` is `{"type": "tool_definition", "definition": {...}}`. Adding `mcp-client-2026-09-15` allows that `definition` to be an `mcp_toolset`. The server's connection details do not go in the definition; they stay in `mcp_servers`.

If the app already sends `mcp-client-2025-11-20`, swap it for `mcp-client-2026-09-15`, which takes its place and includes it. The newer header is available on the Claude API and on Claude Models on Google Cloud (Anthropic managed). Expect responses that fetched a tool list to start with `mcp_tool_listing` blocks.